The `policy-diff` skill of the regulatory-legal plugin, in Anthropic's claude-for-legal repository, has a fallback for a matched policy whose owner is missing from the config. Claude leaves the Owner cell blank in the summary table and appends a note listing the policies without owners. The note tells the user to assign them with `/regulatory-legal:cold-start-interview --redo` or by editing the policy library in `~/.claude/plugins/config/claude-for-legal/regulatory-legal/CLAUDE.md`, so that the plugin's `gap-surfacer` skill can route the gaps. When the library is populated and owners are set, Claude is to say nothing about config.